Every question sent to an appliance maker's repair-help chatbot begins with the same long service manual. The developer, who reaches Claude through a Google Cloud project, wants to know whether that repeated opening text can be reused between requests on this route.

Prompt caching is the feature for repeated prompt content, and it is available on Claude Models on Google Cloud (Anthropic managed), the Claude API that Anthropic runs and Google Cloud bills. Two cache durations are offered: 5 minutes, which is the default, and 1 hour. The developer can rely on automatic caching or place explicit cache breakpoints in the prompt. Cache diagnostics are supported as well.

None of these caching options is marked beta on this offering. To see whether the chatbot's chosen model supports them, the developer reads the **Availability** section of the prompt caching page.